Every night a QA engineer's test suite starts throwaway assistant runs, and a few staging runs from real demos pile up beside them. He wants his Go teardown code to delete the first kind and archive the second.

The Anthropic Go SDK (anthropic-sdk-go) offers both operations on the beta resource `client.Beta.Bedrock.Sessions`. `Delete` calls DELETE /v1/sessions/{session_id}, and `Archive` calls POST /v1/sessions/{session_id}/archive. Each takes a context, the session ID and its own body type.

```go
// deleteBody:  anthropic.BetaBedrockSessionDeleteParams
// archiveBody: anthropic.BetaBedrockSessionArchiveParams
deleted, err := client.Beta.Bedrock.Sessions.Delete(ctx, testSessionID, deleteBody)
archived, err := client.Beta.Bedrock.Sessions.Archive(ctx, demoSessionID, archiveBody)
```

The results differ in type, so they need separate variables. `deleted` is a `*anthropic.BetaManagedAgentsDeletedSession`, whose name has no `Bedrock` in it, while `archived` is a `*anthropic.BetaManagedAgentsBedrockSession`.